An email arrives with a brief, and the end result needs to be a deck and a review meeting. Anthropic lays out a path for this with Claude: the user first triages email, then opens the brief in Word, has the model built in Excel, makes the deck in PowerPoint, and finishes by drafting the invite for the review. Each step keeps the context of the ones before it. "Turn an email into a deliverable" is Anthropic's phrase for this workflow in Claude for Microsoft 365.